**Allowing every subdomain of a host in Claude Tag**

An admin who wants Claude Tag to reach all subdomains of a site, however deeply nested, writes the hostname with a wildcard in the leftmost label, as in `*.example.com`. That pattern leaves out the bare `example.com`, which counts as a different host. If the service listens on something other than `443`, its port has to be listed as well; otherwise `443` stays. The hostname goes in the **Domain** field and the port in the **Ports** field of the **Add a domain** dialog.